**Is region enough when I call Claude Opus 4.6 on Bedrock from Rust?**

*I assumed the Anthropic Rust SDK needs nothing but credentials and a region for `global.anthropic.claude-opus-4-6-v1`. Am I missing something?*

You're missing one line. On Amazon Bedrock's `bedrock-runtime` endpoint, Claude models numbered 4.6 or lower need the client builder to set the `anthropic-version` header to `bedrock-2023-05-31`:

```rust
use anthropic::platforms::bedrock;

let client = bedrock::ClientBuilder::from_env()
    .region("us-west-2")
    .default_header("anthropic-version", "bedrock-2023-05-31")
    .build()?;
```

The reason is the API version. The latest SDK defaults to `2026-10-21`, even through Bedrock, and models numbered 4.6 or lower don't support that version there. Requests to them that carry it can come back with a 400 error. Since `global.anthropic.claude-opus-4-6-v1` falls in that group, keep `.default_header("anthropic-version", "bedrock-2023-05-31")` on the builder whenever you target it.